**Marketplace entry path does not stay inside the marketplace directory**

This Claude Code refusal blocks installing or loading a plugin whose marketplace entry declares a source path that can't be resolved inside the marketplace's own directory. It covers:

- paths that are absolute, climb out with `..`, or are spelled like a network path
- on macOS and Linux, paths with a backslash anywhere after the leading `./`
- entries in a remotely fetched marketplace (git or a URL, for example) reaching their target through a symlink that resolves outside the marketplace directory
- relative entries in a marketplace added from a direct URL to its `marketplace.json`